Approval at launch is no lasting proof of quality for packaged instructions that Claude follows. The workflow a Skill supports may shift, and the models running it evolve, which can produce drift or regressions. To catch these, an enterprise runs the Skill's evaluations again at intervals, listens to what users report, and watches patterns of use. Together these tasks make up the monitor stage of Agent Skills lifecycle management.